**Q: I work in support. If I bring a customer's problem to Claude with the claude-tag-oncall plugin installed, what do I get back?**

Customer-reported problems go through the ticket path of the `incident-investigate` skill. Claude finds the root cause by working from that customer's own failing case, then explains it to you, the reporter, in plain language. It drafts the customer reply and the fix for a person to send, so the drafts come to a human first. Afterwards it follows up until the ticket is closed. Tickets that remain unresolved are escalated into the open items of the handoff, the report made when the oncall rotation changes.